No rate-limit header tells a client when one particular Compliance API budget will reset. On a 429 from this budget, `retry-after` holds a fixed `1` that marks a minimum wait, and any `anthropic-ratelimit-*` values, the reset timestamp included, belong to the parent organization's shared limit. Exponential backoff is the remedy if the refusal repeats. The budget in question is the second request budget carried by the remote session endpoints, which serve sessions that run in the cloud.